# Troubleshooting: a Claude Agent SDK subagent doesn't know what the main agent knows

**Symptom.** The main agent has discussed a failing build at length and delegates the fix to a subagent through the Agent tool. The subagent has no knowledge of the error text, the files involved or the approach already agreed on.

**Cause.** Only a fork, which is a subagent that copies the conversation so far, inherits the parent conversation. Every other subagent starts without it.

**What a non-fork subagent has:**

- its own system prompt, from `AgentDefinition.prompt`
- the prompt string of the Agent tool call
- the project CLAUDE.md loaded via `settingSources`, unless the agent sets `omitClaudeMd`
- tool definitions, either inherited from the parent or narrowed to the subset in `tools`, and filtered for background runs
- the main session's extended thinking configuration

**What it lacks:**

- the parent's full conversation history
- the parent's system prompt
- preloaded skill content, except for skills named in `AgentDefinition.skills`

**Fixes, by what is missing:**

1. *Task details.* File paths, error messages and earlier decisions must be included in the Agent tool's prompt string.
2. *Standing rules.* Instructions in the parent's system prompt never reach a non-fork subagent, so repeat the relevant ones in the agent's own `prompt`.
3. *Skill content.* List skill names in `skills` to preload them at startup. At most the first 32 distinct names in the list are preloaded. A skill that you leave off the list is still available, because the agent can invoke it through the Skill tool.

```python
from claude_agent_sdk import AgentDefinition

fixer = AgentDefinition(
    description="Fixes failing builds.",
    prompt="You repair build failures with minimal changes.",
    skills=["build-conventions"],
)
```